**Q: I'm new to this and work in-house. Will the SaaS review in Anthropic's commercial-legal plugin keep asking me which matter I'm working on?**

Not by default. The saas-msa-review skill in claude-for-legal has Claude check `## Matter workspaces` in the practice-level CLAUDE.md, the team-wide config file. Matter workspaces are per-matter folders for context and outputs. If `Enabled` is `✗`, which is the default for in-house users, the skill uses practice-level context and the matter machinery stays invisible.

The question comes up only when workspaces are enabled and no matter is active. In that case Claude is told to ask: "Which matter is this for? Run `/commercial-legal:matter-workspace switch <slug>` or say `practice-level`."